**`pull_request_review_write` approvals (Claude Desktop, third-party deployments)**

`pull_request_review_write` is a GitHub tool whose approval rule changed in Claude Desktop v4.29.0 (2026-10-27) for third-party deployments. For `managedMcpServers` entries with `server: "github"`, the release made the tool ask before every call, comment-only reviews and thread resolves included. An allow in `toolPolicy` does not remove the prompt, although `toolPolicy` can still block the tool. Where no prompt can be shown, the call is refused.